**We swap External Storage on our Claude Workspace all the time and always detach the old one. I assumed that freed up the slot, so why am I getting `storage_attach_limit_reached`?**

Detaching doesn't free the slot. A Workspace can have at most 100 different External Storage resources attached over its lifetime, and storage that you have detached keeps counting toward the 100 until it is deleted. External Storage here means the resource that `external_storage_id` names as the destination for safeguards data or transcript copies.

Once the Workspace has reached that limit, the Claude API's beta Update Workspace endpoint (POST `/v1/organizations/workspaces/{workspace_id}`) responds with HTTP 400 and `storage_attach_limit_reached` in `error.details.error_code`. The number attached right now isn't what the limit measures. Deletion, not detachment, is what takes a storage resource out of the count.